Hermoso Social Scheduler, a plugin in the Claude marketplace that publishes and schedules posts to a user's connected accounts, can adapt one caption for several channels. The user asks Hermoso to fit the caption to each channel. Its listing discloses who writes the result: "When you ask Hermoso to fit one caption to each channel, that version is written by an AI model".